Every polling run can succeed and a SIEM (security information and event management) system can still lack a Security posture event for good. This happens when the activity appears in the Compliance API Activity Feed later than the usual indexing lag of 1 minute but keeps an earlier `created_at`. If the integration follows a cursor from run to run, or pushes `created_at.gte` ahead each time, its queries no longer cover that timestamp. The cause is an integration that only moves forward, and any Security posture activity can be affected.